**One service of ours uses Agent Skills, and another toggles tools between turns. Can a shared wrapper call the same SDK method for both?**

Plan on two entry points. Mid-conversation tool changes are a beta feature of the Claude API: `tool_addition` and `tool_removal` blocks, placed on a system message, alter the tool set while the cached prefix survives. The Claude SDKs type those blocks on `client.beta.messages`, and the request needs `inline-tools-2026-09-15` or `mid-conversation-tool-changes-2026-07-01` as its beta header. Agent Skills, the packaged instructions and files such as `pptx` or `docx`, go through the non-beta `client.messages.create(...)` on the Messages API with no beta header, using the `container` parameter and the `code_execution_20260521` tool.